**We've had a contractor working with us for a while and I think we got the classification wrong. Can I run the claude-for-legal worker-classification skill to assess it and tell us how to fix it?**

No, on both counts. The `worker-classification` skill in Anthropic's claude-for-legal employment-legal plugin is prospective only, which means it analyzes a proposed engagement before the work starts. Its list of things it does not do includes analyzing an existing working relationship retroactively and advising on remediation if misclassification has already occurred. For existing relationships, the skill's own direction is to consult counsel.